**Legal work that starts from an adaptable artifact**

A legal team that wants a ready-made starting point, one it can tailor using its own data and connectors and then pass along to colleagues across the business, has ready-to-use artifacts available for that purpose. These artifacts are made for legal work, and they are included in Claude for Legal.